Where should the switch go when a team wants to see what its unrepaired integration loses? In the eval runner's configuration, and never in the production code. The switch is `drop_block`, which on Claude API models with preserved thinking (Claude Mythos 5.1 and Claude Haiku 5.5 among them) discards reasoning after an edit to earlier turns rather than failing the request. Running the existing harness this way, before any migration fix and on the eval's frozen inputs, produces Arm 2 of the three-arm protocol for preserved-thinking migrations.